Write and delete scopes on an Enterprise Admin API key grant changes without granting reads. They don't cover read endpoints, with `write:ip_allowlist` as the sole exception. `write:plugins`, for instance, allows uploading and deleting plugins but not calling the Plugins API read endpoints. A key that needs both kinds of call should have the read scope selected as well, which in this case means `read:plugins` together with `write:plugins`.